**`InputStream` and `Path` file params in the Anthropic Java SDK**

`InputStream` and `Path` became accepted types for file params in version 0.7.0 of the Anthropic Java SDK, released on 2025-03-06. `InputStream` is Java's type for a stream of bytes, and `Path` is its type for a file system location. The other feature in 0.7.0 was detection of binary-incompatible Jackson versions.